**I prototyped with Managed Agents on the Claude API and liked how Claude Sonnet 5 reconsidered its plan after each tool result. Production is on Google-managed Google Cloud. Same route there?**

Plan on the Messages API instead. What you saw is interleaved thinking, Claude's reasoning between tool calls. For Claude Models on Google Cloud (Google managed), the feature is listed for the Messages API only, with no Managed Agents entry. Microsoft Foundry looks the same, whether hosted on Anthropic or on Azure.

Claude Sonnet 5 has Available status on the Messages API on all three of those platforms, and there interleaved thinking is on by default as part of adaptive thinking. Managed Agents is listed for the feature elsewhere: the Claude API, Claude Platform on AWS and Claude Models on Google Cloud (Anthropic managed).